**Q: My guess is Vibecode just went with Claude without trying anyone else's models. Am I wrong?**

You are. Anthropic's case study says Vibecode evaluated other leading AI models before settling on Claude, which it made the default model in the Vibecode app, a tool for building mobile apps from a phone without code. Co-founder Riley Brown described the comparison this way: "Claude has consistently been the best AI model that we've used. It's not really close." He said Claude had always been the best for the company, and added: "Without it, people wouldn't be able to build apps directly on their phone." The ranking is Brown's assessment, based on the models Vibecode has used.